Jonas, a frontend developer, used to grab the mockups he attached in Claude Code from a cache folder in his home directory. After an update, new images stopped appearing there and the old ones vanished within days.

The location changed between versions. Up to and including v2.1.274, Claude Code stored attached images in `~/.claude/image-cache/<session>/`. Newer versions put pasted and attached images in an `images/` directory created per session, under the temp directory that the `CLAUDE_CODE_TMPDIR` variable controls. Jonas should look there for recent mockups.

The quick disappearance is also expected. Most session data survives until it passes the `cleanupPeriodDays` age limit, 30 days by default. The cleanup sweep treats `image-cache/` differently and removes leftover directories from other sessions without waiting for that limit.